**Keeping rare cell populations through quality control**

Rare cell populations can be lost when cells are filtered out of a single-cell RNA-seq dataset during quality control. To avoid that loss, one approach is to filter permissively, with default thresholds that keep most cells on purpose. This is the approach advised by single-cell-rna-qc, a skill in the bio-research plugin that Anthropic publishes in its knowledge-work-plugins repository on GitHub. The advice appears there under the wording "Be permissive with filtering".